**Q: I updated Claude Code and picked `fable`, but I seem to be on Fable 5 still. Wasn't there a newer Fable? We sign in through our company's Claude apps gateway.**

There was. Claude Code 2.1.257 (September 1, 2026) added Claude Fable 5.1, model ID `claude-fable-5-1`, and made it the default Fable model. It has a 1M context window and was priced at $10/$50 per Mtok (million tokens), with cache reads for this model at $0.25/Mtok.

Your gateway explains what you see. In Claude apps gateway sessions, that release left `fable` and `best` resolving to Fable 5 for the time being, since a gateway not yet configured for Fable 5.1 rejects it. To use the newer model there, open `/model` and pick Fable 5.1 directly.